**I've already gone through the expert tools and the list tools in Crunchbase MCP. What's left?**

Six more tools remain. Crunchbase MCP, the Claude marketplace listing that brings Crunchbase's private market data into AI tools and agents, has 16 tools in total. Six have names starting with `cb_expert` and four start with `cb_list`. The rest are these:

- `cb_entity_autocomplete`
- `cb_entity_get`
- `cb_search_query`
- `cb_knowledge_center`
- `cb_reference`
- `cb_metering_get_state`

Two of them share the `cb_entity_` prefix, and the other four each stand alone. Note that `cb_search_query` is a separate tool from both `cb_list_query` and `cb_expert_build_search`, despite the overlapping words in their names.